`xdg-utils` is the Linux package that contains the `xdg-open` command, which opens a Claude Code `claude-cli://` deep link from the shell. Minimal server images, containers, and WSL distributions often ship without it, so the shell reports that `xdg-open` isn't found. Install the package with your distribution's package manager and rerun the command, for example:

```bash
sudo apt install xdg-utils
```

If `xdg-open` then runs but nothing opens, it may have no desktop environment to dispatch the link to.